Prompt caching, as taught in the Claude Academy course on Claude with Google Cloud's Vertex AI, pays off most when an application sends Claude identical content repeatedly. Three kinds of content are commonly resent this way: tool schemas (the definitions of the tools given to Claude), system prompts and message histories. Tool schemas and system prompts that remain stable across many requests are the ideal candidates. Dynamic content that changes frequently won't benefit from caching.